The whole history should still go out on the next request even when the model changed on its own. Perhaps a refusal led to a fallback, a server-side fallback or router chose a different Claude model, or a model from another provider handled a turn. Watch for a turn that holds a `fallback` block, since a separate rule says which of its blocks to leave out. Preserved thinking, which governs reuse of thinking blocks on supported Claude models, treats these as switches your code doesn't make.